Two prompts for Claude Opus 5.6 can be sent from Go as one asynchronous job. Each prompt gets a custom ID, a model, a token limit and its messages. The call hands back an error value and a batch whose `ID` and `ProcessingStatus` fields identify it and report its state. In the Anthropic Go SDK, the Message Batches API method that does this is `client.Messages.Batches.New`.

```go
batch, err := client.Messages.Batches.New(ctx, anthropic.MessageBatchNewParams{
    Requests: []anthropic.MessageBatchNewParamsRequest{
        {CustomID: "haiku", Params: anthropic.MessageBatchNewParamsRequestParams{
            Model:     "claude-opus-5-6",
            MaxTokens: 16000,
            Messages: []anthropic.MessageParam{
                anthropic.NewUserMessage(anthropic.NewTextBlock("Write a haiku about rain")),
            },
        }},
        {CustomID: "limerick", Params: anthropic.MessageBatchNewParamsRequestParams{
            Model:     "claude-opus-5-6",
            MaxTokens: 16000,
            Messages: []anthropic.MessageParam{
                anthropic.NewUserMessage(anthropic.NewTextBlock("Write a limerick about snow")),
            },
        }},
    },
})
if err != nil {
    log.Fatal(err)
}
fmt.Println(batch.ID, batch.ProcessingStatus)
```